Agent-loop efficiency levers reduce latency when a Claude API agent makes many model calls within one loop. Four apply to this case: prefetching what the application already knows, returning more per call, moving steps into code, and programmatic tool calling. Two of them carry a side effect worth measuring. A prefetch can delay the first visible output, and returning bigger pages of results adds input tokens for the model to read.